# Worked example: self-hosted Claude Managed Agents on GKE with Google Cloud models

A team runs a self-hosted Claude Managed Agents server on Kubernetes in GKE. It wants model calls served by Claude Models on Google Cloud (Google managed) and billed to its project, `my-project`.

The team starts with the server's settings file:

```yaml
inference:
  provider: vertex
  region: us-east5
  project_id: my-project
```

The `region` field can't be omitted. Its value is either a location of Google Cloud's Agent Platform that offers the team's models, or `global`. The `project_id` field identifies where calls are made and billed. Should the account hold a model under a different ID, an optional `model_id_overrides` entry such as `claude-haiku-4-5: claude-haiku-4-5@20251001` maps it.

For authentication, the `vertex` provider uses Google Application Default Credentials. These come from the file named by `GOOGLE_APPLICATION_CREDENTIALS`, or from the service account that Compute Engine, Cloud Run, or GKE attaches. On Docker Compose, the team could pass the variable and file to the server. The Kubernetes server chart passes no Google Cloud, AWS, or Azure variables, so the team uses workload identity:

1. It looks up the annotation name in the chart's `values.yaml`.
2. It creates a service account carrying that workload identity annotation.
3. It sets `server.serviceAccountName` to the account's name.

The extra setting `server.azureWorkloadIdentity` applies to Azure Kubernetes Service, so the team leaves it alone.

On the Google Cloud side, the identity receives `roles/aiplatform.user` on `my-project`. The team also enables the `aiplatform.googleapis.com` API and each Claude model its agents use in that project.